"How Anthropic employees use Claude Tag," published by Anthropic on August 28, 2026, described three workflows: producing customer-ready collateral, consolidating Slack requests and issue reports, and running marketing legal review. The post said each one was saving Anthropic employees hours or days of work and enabling projects that would not have happened before. It added that results vary with the task, the tools connected and how Claude Tag is set up.